**Compacting a message thread by starting another**

Message threads (Claude Messages API beta, header `message-threads-2026-08-12`) don't support compaction, and a thread is append-only, so its earlier turns can't be swapped for a summary. Compacting means beginning a new thread. Write the summary in your own code, put it in `messages` as an ordinary message, include `system` and `tools`, and add:

```json
"thread": {"type": "create"}
```

Later continue requests then use the latest response `id` from the new thread.